"No replay on reconnect" is a limitation of Claude Managed Agents (beta) live previews. The `event_delta` events that carry partial assistant text are delivered solely to the connection that opted in with `event_deltas[]`, and solely while that connection stays open. The rule is identical for the session-level stream (`GET /v1/sessions/{id}/events/stream`) and for every thread stream (`GET /v1/sessions/{sid}/threads/{tid}/stream`). If a connection opens after a model request has started, it gets no deltas for that in-flight event.